To drop URL fetching and web search from an agent managed through the Terraform provider, write each tool's name as a key and give it `enabled = false`. Those two objects go in `configs`, under the `agent_toolset_20260401` key that stands for the built-in toolset of Claude Managed Agents (beta). The whole value is assigned to `tools` on the `anthropic_beta_agent` resource:

```hcl
tools = [{ agent_toolset_20260401 = { configs = [{ web_fetch = { enabled = false } }, { web_search = { enabled = false } }] } }]
```